**While setting the served version of our Claude Enterprise plugin, I also sent a new `description` in the same POST. It came back 400. Why?**

`POST /v1/organizations/plugins/{plugin_id}` in the Claude Enterprise Plugins API updates one field only, `served_version_id` (the version members receive), and that field is required. Any extra field makes the request fail with `400`. Send exactly this shape:

```json
{"served_version_id": "pluginver_01Jd5sK2nQ8wE4rT6yU1iO3p"}
```

You also get `400` if the field is missing, is `null`, lacks the `pluginver_` prefix, or is the word `latest`. An ID that isn't a version of this plugin returns `404`, so take IDs from `GET /v1/organizations/plugins/{plugin_id}/versions`. A plugin's `description` comes from the uploaded files, not from this call.